Type mismatch when adding the advisor tool

"My Go code builds `Tools` as `[]anthropic.ToolUnionParam`, like my other tools. Can't get the advisor tool into it. Wrong slice?"

Yes. The Claude API's advisor tool is in beta, so the whole request goes through the Go SDK's beta namespace: `client.Beta.Messages.New`, `anthropic.BetaMessageNewParams`, a `Tools` slice of `anthropic.BetaToolUnionParam`, and the beta flag in `Betas`.

```go
response, err := client.Beta.Messages.New(ctx, anthropic.BetaMessageNewParams{
    Model:     "claude-sonnet-5-6",
    MaxTokens: 4096,
    Tools: []anthropic.BetaToolUnionParam{
        {OfAdvisorTool20260301: &anthropic.BetaAdvisorTool20260301Param{
            Model: "claude-opus-5-6",
        }},
    },
    Messages: []anthropic.BetaMessageParam{ /* ... */ },
    Betas:    []anthropic.AnthropicBeta{anthropic.AnthropicBetaAdvisorTool2026_03_01},
})
```

The top-level `Model` is the executor and the tool's `Model` is the advisor, which must be >= the executor. Invalid pairs return 400.